**`roles[]` values for Claude Enterprise organizations**

For a Claude Enterprise organization, the `roles[]` filter of `GET /v1/organizations/users` (List Users, a beta Claude API endpoint) accepts `user`, `owner`, `primary_owner`, `membership_admin` and `managed`. Supplying more than one returns members whose `role` matches any of them. Values such as `admin`, `developer`, `billing` and `claude_code_user` belong to the set accepted by Console and API organizations instead.